**Q: If I want to revisit one part of the legal-builder-hub setup interview, I have to sit through the whole thing again, don't I?**

You don't. The legal-builder-hub plugin in Anthropic's GitHub repository anthropics/claude-for-legal gives its cold-start interview three ways to be re-run:

```
/legal-builder-hub:cold-start-interview --redo
/legal-builder-hub:cold-start-interview --redo <section>
/legal-builder-hub:cold-start-interview --check-integrations
```

The first form, `--redo` alone, runs a full re-interview. Adding a section name, as in `--redo <section>`, re-interviews only that part, which is what you want here. The third, `--check-integrations`, re-checks what is connected. It is meant for use after adding or removing an MCP connector and leaves your role and practice profile untouched.